# Worked example: reviewing a vendor SOW

Suppose in-house counsel has a statement of work (SOW) under which a vendor will create work product for the company. She uses the `ip-clause-review` skill from the ip-legal plugin in Anthropic's claude-for-legal repository and passes it a file path, though a Google Drive link or pasted text would also be accepted:

```
/ip-legal:ip-clause-review ~/Documents/vendor-sow.pdf
```

Had she typed the command with no agreement, the skill would have Claude ask for one.

Claude's instructions begin with the team's practice profile, which supplies the header for work product, the people who approve deviations at each severity, and the jurisdiction footprint. That footprint bears on whether work-for-hire applies, whether an implied assignment fills a gap, whether moral rights waivers are enforceable and how broad a license grant can be.

Next comes Step 1, called Orient: one fast read of the whole agreement to settle five points. For this document the type is consulting or SOW, and the company is the party receiving rights. The remaining three points are the counterparty's name and sophistication (individual, startup or BigCo), any consideration flowing for the IP specifically (salary, fee, royalty, upfront payment, equity or none), and the governing law and venue, including whether the profile flags that jurisdiction as escalate/never.

Because the document is an SOW, the assignment gap check runs first, as it would for employment, consulting and work-for-hire documents. If the assignment wording is weak or absent, Claude is to flag it loudly at the top of the memo, since the skill considers ownership and assignment hard to fix later and liable to surface years afterward in M&A diligence, financing or litigation. Claude also checks consistency across clauses and notes jurisdiction implications such as moral rights, work-for-hire, implied license and patent indemnity.